Staging at a pet-boarding reservation service runs on Docker Compose, and production runs on Kubernetes. An engineer has added the agents' signing key and settings in both places and wants one final command that works for each.

The two deployments finish differently. Setting up the agent identity issuer on self-hosted Claude Managed Agents, which lets the server sign short-lived tokens that name agents, ends with a step that depends on the deployment. In the Compose stack, don't use a restart. Run this from the Compose file's directory:

```bash
docker compose up -d
```

On Kubernetes, follow the procedure called "Apply a change to the settings file". That procedure is also the one to use after a change to the settings or key files alone, for example when staging later gets another audience in its settings.